**A separate credential script for Windows devices in Claude Desktop on 3P**

Every platform runs the same credential helper, the script in `inferenceCredentialHelper`, unless Claude Desktop on 3P (third-party mode) is told otherwise. From version 2.2553.0, an administrator can give Windows devices their own script by supplying its full path, and those devices then run it in place of the shared helper. If a bootstrap server delivers the path, it applies by default only after user approval, unless machine-scoped device management set that server's address. The app calls this setting "Helper script (Windows)", with the key `inferenceCredentialHelperWindows`.